The Amazon Location Service plugin in the Claude plugin marketplace is used by asking Claude to help add location features to a project. Its listing offers five example prompts: "Add an interactive map to my web app using Amazon Location Service", "Implement a places search autocomplete with Amazon Location Service", "Calculate a driving route between two addresses and display it on a map", "Set up geocoding to convert addresses to coordinates in my app" and "Add address verification to my checkout form using Amazon Location Service".